**Two attachments skipped for two reasons**

An accountant named Jonas uses his firm's bookkeeping assistant, built on Claude Managed Agents (beta, Claude API). He attaches two documents, and the assistant's summary covers neither. The developer on call, Ines, opens the session's history with `GET /v1/sessions/{session_id}/events`.

She finds two `session.error` events with different `error.type` values. The first, `media_processing_failed_error`, means the agent went on without an image or document because its content could not be read. The second, `file_not_found_error`, means the agent went on without an image or document because its File no longer exists or the session cannot access it.

In both cases the agent continued without the attachment, which is why Jonas still received an answer. Ines asks him for a readable copy of the first document, then checks whether the second File still exists and is accessible to the session.